**Ask an admin: billing Claude usage by client-matter number**

*"Our firm runs Claude Enterprise with a claude.ai project for each engagement. Finance wants spend by client-matter number, and the numbers are kept in our practice system. The partners also want a cap on each member's spend and some changes to how Claude is set up in Slack. A sister company on Claude Console wants a cost breakdown too. Does one feature cover all this?"*

It takes four tools, and project tags cover the first request.

A project tag (beta) is a label that your organization places on a claude.ai project, using a code that you already have. A cost center example is `cost_code` set to `CC-4410`, and a client-matter number works the same way. Reports then group Claude Enterprise usage and cost by the tag, so projects that share a code produce one total. Since your numbers live in another system that claude.ai should match, have that system set the values through the Admin API. The same route helps once the project count outgrows tagging by hand. Tag key names and values are visible to everyone in your organization, so leave sensitive information out of them.

For the per-member cap, use the Spend Limits API.

For Slack, use the Claude Tag API. It changes Claude's settings in Slack and has no connection to project tags, however similar the names sound.

Your sister company needs a different approach, because project tags are for Claude Enterprise organizations. A Claude Console organization splits cost by workspace with the Usage and Cost Analytics API.